**`AskUserQuestion` render site in Claude Code mods**

`AskUserQuestion` is the render site for the dialog Claude opens to ask the user a question in Claude Code. A mod's `ui.render` hook can't replace it, though the hook can add to it. The returned element tree must hold the reference to Claude Code's drawing, obtained from `next(e)`, exactly once, with the mod's elements above it. For any other tree, Claude Code draws its own dialog.